The session browser pattern, built on the Claude Agent SDK's session management functions for listing, reading, renaming, tagging and forking stored conversations, is the pattern behind the session sidebar in Claude Code Desktop and in the VS Code extension. Those primitives are not tied to Anthropic's own interfaces. Any UI placed on top of the Agent SDK can use them, whether it is a desktop app, an IDE extension or an internal chatbot.